**Two upgrade documents for an Anthropic SDK disagree. Which do I trust?**

*We're moving our Anthropic SDK package to a new major version. I have one upgrade write-up that says one thing and the guide in the GitHub repo that says another, and honestly I'm stuck.*

Follow the guide in the SDK's repository. Anthropic's SDK major-version upgrade guides are the authoritative lists of changes for upgrading the SDK package itself across a major version, so the repository guide wins when another upgrade document conflicts with it. If your move is the Anthropic Python SDK going from 0.x to 1.x, that guide is `MIGRATION.md` in `anthropics/anthropic-sdk-python`. These guides concern the package version. Migrating to a different Claude model has separate per-model migration guides.